Bongani Dang, who manages developer tooling, kept hearing from staff that a caution appeared even for plugins from Anthropic's official catalog. Some took it as a sign of a bad plugin, and he wanted to add the company's own guidance to it.

In Claude Code's `/plugin`, the details pane opened from the **Discover** or **Marketplaces** tab shows one identical trust warning for every plugin, regardless of marketplace. It says that plugins can run code on your computer with access to your files and shell, and that Anthropic does not control the MCP servers, files, or other software in plugins and cannot verify that they will work as intended or won't change.

To add his own wording, Bongani sets `pluginTrustMessage` in managed settings, and Claude Code appends that text to the warning.